**Avoiding the offer of a slot that is already booked**

Suppose a prospect picks Thursday from a reply, and the business owner turns out to be booked that day. A second exchange and an apology follow, which cancels the benefit of having responded fast. Preventing this means checking the live calendar, allowing for working hours and travel between jobs, and never suggesting plausible-sounding times unchecked. Without a connected calendar, the reply asks when the prospect is available. Claude receives these instructions from the speed-to-lead skill in Anthropic's Small Business plugin.